**Are migrated plugins scanned, and does the Code sandbox stay on?**

*I turned on **Skill and plugin security scanning** ahead of our Claude Desktop migration to Claude Enterprise, so I figure incoming plugins get scanned and arrive disabled. And Code sessions stay sandboxed as before?*

Neither assumption is safe. Plugins that migrate are not scanned. Skills and plugins come over in whatever state they had, enabled or disabled, along with their hooks and tool permissions.

As for Code sessions, the command sandbox remains on only where `allowedWorkspaceFolders` is set in the policy or profile itself. A list sent only by a bootstrap server doesn't count. That same list also determines which folders tasks keep, so review it before deploying.